**Q: I want to sign out of Claude Code and come back in with different credentials. Does logging out just drop the login, or does it touch anything else?**

Type `/logout` at the Claude Code prompt to log out so that you can re-authenticate. It does more than drop the login: logging out also resets your first-launch setup state. The next time you run `claude`, Claude Code walks you through both login and setup again. If your real goal is to stay signed in to two accounts at once, such as work and personal, give each account its own configuration directory with the `CLAUDE_CONFIG_DIR` environment variable.